Missing search results and failed fetches for one particular site can share a cause in a Claude Managed Agents environment with `limited` networking. If the environment's host list does not match the site, `web_search` drops its results and `web_fetch` answers with an error result. Adding the host resolves that mismatch, with a side effect to weigh first: the sandbox gains access to the same host. The list in question is the environment's `allowed_hosts`.